**Delete app and Delete: two controls, one permanent result**

**Delete app** sits under **Danger zone** on a Linked billing app's **Settings** tab in the Claude Console. Save or discard unsaved changes first, click it, and confirm with **Delete app**. **Delete** is the alternative, in the app's row menu on the OAuth apps page. Either one unlinks every customer and can't be undone. Anthropic doesn't email those customers, so tell them ahead of time. Linked billing is part of the Claude Platform OAuth beta.